**Q: What's MCP error -32042?**

Code `-32042` is the `URLElicitationRequiredError` defined in MCP proposal SEP-1036 (created 2025-07-22). A server MAY return this JSON-RPC error when it cannot process a request until an elicitation is completed, and it indicates that a URL mode elicitation is required. URL mode is the kind of elicitation that directs the user to an external URL for an interaction such as third-party authorization.

Its use is restricted: the server MUST NOT return `-32042` except when the user interaction requires URL mode elicitation. SEP-1036 has Final status and preserves the design as accepted, without later protocol changes, so consult the current MCP specification and its changelog for authoritative requirements.